Success and unrecoverable failure share one final status in Claude Managed Agents. Either way the session can no longer be used, and the state cannot be reversed. To find out which ending occurred, a developer fetches the session. It also pays to watch the stream for `session.error` events, since that is where errors appear instead of in a status value. The status common to both endings is `terminated`.